The single-cell-rna-qc skill, which gives Claude quality control abilities for single-cell RNA-seq data, is distributed as a downloadable ZIP file. It can be used in two products, and each treats the ZIP differently. For Claude Code, the file is unzipped into a local folder inside `~/.claude/skills/`. For Claude.ai, the skill is uploaded as a zip file.